**50M+ brands behind a Claude plugin**

An index of 50M+ brands, meaning upward of 50 million, is what one Claude marketplace listing cites as the backing for its plugin. That plugin supplies brand identity to Claude so that generated decks, emails, and assets look and sound on-brand. Both the index and the plugin belong to the same name, Brandfetch, and the count is as stated on its marketplace page.